# How to turn off audience checks and MCP background jobs in Claude Desktop on 3P

Two behaviors tied to MCP connectors are switched off in different places.

## The check of who can read a file or an email

On Claude Desktop 20.24353.0 or later, with a Google Drive or Gmail server in `managedMcpServers`, Claude can find out whether outsiders can read a Drive file or folder, or would get an email, before it writes or sends. To do so, Claude Desktop reads the item's Drive sharing list and may list as many as ten of the user's own files, without asking the user, through Drive tools that Claude can already use unprompted.

To disable it:

1. Start from your full configuration as JSON. In the Enterprise Admin Console, begin with the current configuration, because an import replaces what is there.
2. Add `mcp__mcp-registry__audience_information` to `disabledBuiltinTools`.
3. Import the JSON.

The import is necessary because the tool picker omits this name, both in the in-app configuration window and in the console.

## Background jobs in Code sessions

On Claude Desktop 19.28495.1 or later, a tool of a remote server that Claude Desktop connects can run as a background job in a Code session. Claude ends its turn and begins another on its own once the job finishes.

To disable these jobs, set `CLAUDE_CODE_DISABLE_MCP_TASKS` to `1` under `env` in Claude Code managed settings. Follow Anthropic's procedure "Add a key to Claude Code managed settings" when you do, since new managed settings can replace Claude Desktop's policy, sandbox included.